The example prompt for the Delegation exercise in Claude Academy's AI Fluency Framework Foundations course opens a conversation with Claude about a delegation plan, meaning a plan for which parts of a task go to AI and which do not. It reads:

```
Hi Claude, I'm preparing how to [insert task] and want to discuss with you what a delegation plan may look like for figuring out which parts I should delegate to an AI like you vs. not. Can you help me with this?
```

The learner replaces `[insert task]` with their own small task.